Click, wait or escalate: the right move for a cloud account not shown as Linked in the Verification Portal for Claude Platform follows from its status on the **Linked accounts** page. Contacting the account team or Anthropic support fits a stall in user profile sharing that persists, labeled **Taking longer than expected**. Waiting fits sharing that Anthropic is still carrying out, labeled **In progress**. Use **Retry verification** on an account marked **Verification failed**, and **Continue verification** on one marked **Waiting for verification**.